**Why does my next-page request suddenly return 400?**

*I'm paging through a cost report from the Claude Enterprise Analytics API. Halfway through I added another product to my filter and kept going from where I was, and now I get a 400. Did my cursor expire?*

The cursor was rejected because the query changed. On the cost and usage endpoints of the Claude Enterprise Analytics API, a pagination cursor is bound to the query that issued it. Passing an old cursor after changing `products[]`, `group_by[]`, `order_by`, the date range, or any filter produces a 400 error.

Keep every query parameter identical until you finish the sequence of pages. When you want different parameters, drop the cursor and start again from the first page with the new query.